# Briefing: The Zoom Plugin's Form Completion Assistant

**What it is.** Form Completion Assistant with Co-Browsing is a use-case guide inside the partner-built Zoom plugin in Anthropic's knowledge-work-plugins repository on GitHub, filed under `skills/general/use-cases`. Its subject is helping customers through complex forms in real time with visual assistance and privacy-protected co-browsing, a session in which a support agent joins the customer on the form and helps them complete it.

**The problem it addresses.** The guide identifies high form abandonment rates and attributes them to complexity, confusion, or a lack of confidence in data entry.

**The proposed solution.** It recommends implementing the Zoom Cobrowse SDK so that an agent can give real-time visual guidance while privacy masking protects sensitive customer data. Two related skills are listed: the Zoom Cobrowse SDK and Customer Support Co-Browsing.

**Where it applies.** Three sectors are named, each with four kinds of form:

- Financial services: loan applications, account opening forms, investment questionnaires and insurance claims.
- Healthcare: patient intake forms, insurance enrollment, medical history questionnaires and telehealth registration.
- E-commerce: complex checkout flows, B2B order forms, subscription sign-ups and custom product configurators.

**How it demonstrates the idea.** The guide's sample is a four-step loan application, drawn from the financial services list, in which masking is selective. In the identification step, the SSN and date of birth are hidden from the agent. The financial step is only partly masked: bank account and routing numbers are hidden, while annual income and employer name stay visible. Beside every masked field the customer reads the note "This field is hidden from support agents".